`CLAUDE_CODE_RETRY_WATCHDOG=1` makes Claude Code keep retrying transient capacity errors, which suits unattended Agent SDK runs that have to wait through longer outages. On Claude Code v2.1.199 or later, setting it has two further effects. The cap of `15` on `CLAUDE_CODE_MAX_RETRIES`, the maximum number of API retries, doesn't apply, and the default for other transient errors is `300` retries. From Python, pass the variable in `ClaudeAgentOptions.env`.

```python
from claude_agent_sdk import ClaudeAgentOptions

options = ClaudeAgentOptions(env={"CLAUDE_CODE_RETRY_WATCHDOG": "1"})
```